**Not reminding an executor that already asked for advice**

Telling an executor model that it has not consulted the advisor would be wrong if it already did. A Python agent loop on the Claude API's advisor tool (beta header `advisor-tool-2026-03-01`) avoids that by scanning each response's content for a block whose `type` is `server_tool_use` and whose `name` is `advisor`, then carrying the answer forward across turns:

```python
advisor_called = advisor_called or any(
    block.type == "server_tool_use" and block.name == "advisor"
    for block in response.content
)
if turn == NUDGE_TURN - 1 and not advisor_called:
    messages.append({"role": "user", "content": NUDGE_TEXT})
```

`NUDGE_TURN` picks the turn and `NUDGE_TEXT` is the reminder. The gatekeeping Boolean is `advisor_called`.